**Q: I pasted a huge log file into Claude Code and expected the token counter by the spinner to jump, since I assumed it counts everything I send. It didn't. Is it broken?**

It's working as designed, because that counter leaves out whatever Claude Code sends to the model. Your prompt, the conversation history, and the rest of your context don't move it, so a large pasted log has no effect on the number.

The count beside the spinner covers output that the current turn generates. That includes the text and tool calls Claude streams back, Claude's thinking, and the output of subagents that run in the foreground. It is a live approximation of one turn's output.